**Legacy ZDR: the promise and its two exceptions**

Legacy ZDR, short for legacy zero data retention, concerns storage at rest. Under this arrangement, Anthropic stops holding a customer's prompts and responses once the Claude API response has been returned. Two exceptions apply: storage needed to comply with law and storage needed to combat misuse. Anthropic's zero data retention article on privacy.claude.com sets out what Anthropic still retains while a ZDR agreement is in place.